# How to Control Your Camera and Audio and Listen for Events with the Zoom Video SDK for Windows

These steps follow the singleton hierarchy guide in the partner-built Zoom plugin of the anthropics/knowledge-work-plugins repository. According to the guide, every feature uses one pattern: navigate from `sdk`, the root `IZoomVideoSDK` object, to a singleton helper, and then use that helper.

**1. Test the devices.** The microphone and speaker tests have their own helper, whose getter begins with a capital `G`.

```cpp
sdk->GetAudioDeviceTestHelper()->startMicTest();
sdk->GetAudioDeviceTestHelper()->startSpeakerTest();
```

**2. Start the camera.**

```cpp
IZoomVideoSDKVideoHelper* videoHelper = sdk->getVideoHelper();
videoHelper->startVideo();
```

The same video helper offers `stopVideo()`, `switchCamera(deviceId)` and `getCameraList()`. Keep in mind that helpers govern only your streams: `startVideo()` and `stopVideo()` affect your camera and nobody else's. Other users' video is seen by subscribing through their Canvas or Pipe.

**3. Handle audio.** `sdk->getAudioHelper()` provides `startAudio()`, `muteAudio(user)`, `unmuteAudio(user)`, `getMicList()` and `getSpeakerList()`.

**4. Subscribe to video.** Subscriptions add one step, because the user object must be fetched first.

```cpp
IZoomVideoSDKUser* user = sdk->getSessionInfo()->getMyself();
IZoomVideoSDKCanvas* canvas = user->GetVideoCanvas();
canvas->subscribeWithView(hwnd, aspect, resolution);
```

**5. Register for events.** Event-driven features need a class derived from `IZoomVideoSDKDelegate`, an interface with 80+ callbacks. Once the class is registered with `addListener`, events arrive automatically.

```cpp
class MyDelegate : public IZoomVideoSDKDelegate {
    void onUserVideoStatusChanged(...) override {
        // React to video status changes
    }
    // ... all 80+ callbacks
};

sdk->addListener(new MyDelegate());
```